**Submit for review** is the Claude Console button that publishes a Sign in with Claude app (beta), the step that opens it to any Claude user once Anthropic approves. It gets clicked twice. The first click is on the app's page, and the Console allows it only after unsaved changes on the app's tabs are saved. A dialog box follows, which may present **Prove your domain**, **Include your connectors**, and a checkbox for accepting terms. Complete whichever of these appear, then click **Submit for review** in the dialog box to send the app.